Asking for four pieces of information at once, rather than in sequence, sped up development further at HubSpot, according to Francesco Signoretti, an engineering lead there. He had seen this simultaneous style of request from Claude Sonnet 4.5. The comparison he drew was with Claude Sonnet 4, which he described as more sequential when it asked for information. The observation is his own, recorded in Anthropic's HubSpot case study.